**Can I pay more to get Claude's output faster? And does that price jump again on very long prompts?**

Fast mode does this. It delivers up to 2.5x higher output tokens per second at premium prices. Those prices hold across the full context window, including requests with more than 200k input tokens.

| Model | Input per million tokens | Output per million tokens |
| --- | --- | --- |
| Claude Fable 5.2 | $16 | $80 |
| Claude Mythos 5.2 | $16 | $80 |
| Claude Opus 5.6 | $8 | $40 |
| Claude Opus 5.5 | $8 | $40 |
| Claude Opus 5 | $10 | $50 |

All figures are in USD. For Claude Opus 5, fast mode is in research preview. Mythos 5.2 has limited availability, and the platforms offering fast mode are listed per model.